Suppose a developer works in a Claude Console organization with no parent above it and wants the Compliance API switched on. Such an organization is called standalone. Provided that it is eligible for the Compliance API, the person who can enable it is an organization admin. Eligibility is a condition of this rule, so the rule does not extend to every standalone Claude Console organization.